**One regional team, organization-wide export power**

A team that works in a single region of Claude Platform on AWS might seem a low-risk owner for telemetry export. However, one telemetry destination is able to export from all workspaces across all regions of the organization. The team should be trusted with that full body of telemetry before it may call `POST /v1/organizations/telemetry_destinations`, authorized by `CreateAccountTelemetryDestination`, or `POST /v1/organizations/telemetry_destinations/{id}`, authorized by `UpdateAccountTelemetryDestination`.